After updating Claude Code, a mobile developer sees a download command fail immediately with her sandbox on. No question interrupted the turn, and she suspects that her network is broken.

The sandbox, which limits the sites that commands can reach, got a different network prompt in Claude Code 2.1.349 (December 16, 2026). That release changed it so that a command to a site you haven't allowed fails at once, and a card asks about the site after the turn.

She answers the card with one of two key sequences:

- `Ctrl+X O` allows the site for this session.
- `Ctrl+X Y` allows the site always.

Claude then retries. For a mirror that she needs only this afternoon, she presses `Ctrl+X O`. For the package registry that her project uses daily, `Ctrl+X Y` saves her from answering again.